A support team's in-house programmer wants his code to react whenever someone posts a message in Zoom chat, and as a first step he just wants to see what arrives. In Zoom Rivet, a `TeamChatClient` subscribes to webhook events through `webEventConsumer.event(name, handler)`, where the first argument names the event and the second is the function to run. The Rivet getting-started pattern in the Zoom plugin, found in Anthropic's knowledge-work-plugins repository, listens for `chat_message.sent` and logs the payload:

```javascript
teamchatClient.webEventConsumer.event("chat_message.sent", ({ payload }) => {
  console.log("event", payload);
});
```

Here `teamchatClient` is the `TeamChatClient` instance built earlier. The handler destructures `payload` from its argument, which lets him inspect it before writing real logic.